**For an internal admin page written in Ruby, I need an index view of our Claude Managed Agents environments and a detail view for one. Which SDK methods back those two screens?**

Use `list` for the index and `retrieve` for the detail view. Both live on `client.beta.environments` in the Anthropic Ruby SDK:

```ruby
# Index view
environments = client.beta.environments.list

# Detail view
env = client.beta.environments.retrieve(environment.id)
```

`list` can be called without arguments. `retrieve` takes the ID of one environment, a string that begins with `env_`, as returned by `client.beta.environments.create`. An environment is the object that a session refers to through `environment_id` and that holds settings such as its networking configuration. The same ID goes to `archive` and `delete` if the page later gains those actions.